The Common Room connector for Claude, a plugin in the Claude marketplace, supports three kinds of lookup according to its listing. Users can research accounts and contacts, surface buying signals, and browse activity history. All three are done through natural language, meaning that the user asks Claude in ordinary words for the information about an account or a contact.